**All my Claude API calls from Go should carry a custom header, but one call needs a different value. Do I have to build a second client for that?**

One client is enough. With the Anthropic Go SDK, passing `option.WithHeader` to `anthropic.NewClient` attaches the header to each request that client sends. For the exception, pass `option.WithHeader` again on the individual call with the same header name, and that value overrides the client-level one.

```go
client := anthropic.NewClient(
	option.WithHeader("X-Some-Header", "custom_header_info"),
)

message, err := client.Messages.New(context.TODO(), params,
	option.WithHeader("X-Some-Header", "some_other_custom_header_info"),
)
```

In this example `params` is your `anthropic.MessageNewParams`. The call shown sends `some_other_custom_header_info`, while the client's other calls send `custom_header_info`.